A sales enablement lead at a logistics software company is standardizing how her reps get ready for meetings. First conversations, renewals and rescue attempts all need different preparation, and she wants one written breakdown of them.

The call-types guide in the Common Room plugin provides one. The plugin is partner-built, lives in Anthropic's knowledge-work-plugins GitHub repository, and connects Claude to Common Room's MCP server. The guide is a reference file of the plugin's call-prep skill, found at:

```
partner-built/common-room/skills/call-prep/references/call-types-guide.md
```

It covers six call types: Discovery, Demo, Expansion, Renewal/Retention, QBR (Quarterly Business Review) and Save/Risk. Each entry states one goal and then lists prep steps. A Renewal/Retention call, for example, has the goal "Secure renewal; address any risk," while a Save/Risk call aims to "Understand and reverse negative trajectory."